**Q: I'm new to AI governance. How did Jamf set rules for Claude without making everyone wait for approvals?**

A: Jamf built a governance model called "One Framework, Three Roads." According to Anthropic's case study, it was developed by Nick Benyo, Principal Solutions Architect on Jamf's Enterprise AI and Automation team. The "one framework" is a single consistent set of principles around data security, acceptable use and documentation. The "three roads" are three distinct paths based on use case complexity, named the Express lane, the Toll Road and the Off-Road path. Jamf designed the model to be self-sorting rather than a gate that slows adoption, so nobody has to ask which process applies.